A wrongly identified export file is worse than an unidentified one, because the wrong one will be joined into the plant's data. For that reason Claude for Manufacturing does not let a guess made from a file's headers stand until the user has confirmed it. The files in question sit in the folder that already receives the plant's scheduled exports, and the plugin builds on that folder and not on a connection to the MES. Listing the files, confirming each, and noting each one's refresh cadence and coverage window is the work of Step 3 in the `onboarding` skill.